**Keeping a prompt from being sent**

To stop a submitted prompt in Claude Code, a mod's hook answers the event itself and must decide before it calls `next`, since dropping after the prompt has gone through causes a hook failure. The text returns to the prompt input, and the user is shown the reason. The JavaScript hook handles `prompt.submit` and returns an object with a `drop` field:

```javascript
on('prompt.submit', async () => {
  return { drop: 'the reason' }
})
```